**`allowed_callers` within a full tool definition**

`allowed_callers` is the field that makes a tool callable from Claude's code in programmatic tool calling on the Claude API. It joins `name`, `description` and `input_schema`:

```json
{
  "name": "query_database",
  "description": "Execute a SQL query against the sales database. Returns a list of rows as JSON objects.",
  "input_schema": {
    "type": "object",
    "properties": {"sql": {"type": "string", "description": "SQL query to execute"}},
    "required": ["sql"]
  },
  "allowed_callers": ["code_execution_20260120"]
}
```

The description's second sentence states the output format. The request must also list code execution tool version `code_execution_20260120` or later. `allowed_callers` guides Claude and is not a security boundary, so clients should still handle a direct `tool_use`.